On Monday morning, the backend of a plant-care chatbot began rejecting every question with HTTP 403. Over the weekend a teammate had moved the service to a new Google Cloud identity, and the request body hadn't changed at all.

The bot calls Claude Models on Google Cloud (Anthropic managed), which relies on Google Cloud IAM for access control. Each API route requires one permission from the `claude.googleapis.com` service, and Google Cloud answers with HTTP 403 when the caller lacks it. Editing the prompt won't help, because the gap is in what the new identity holds.

The developer matches the failing route to its permission. Here the route is `POST /v1/messages`, which needs `messages.create`. The predefined role `roles/claude.user` includes that permission, so granting it to the new identity on the Google Cloud project supplies what was missing.